`replayed thinking blocks in the later request: N` tells a reader of `prefix_diff.py` output whether a result carries any weight. The Python script compares consecutive captured Claude API requests for edits that break preserved thinking, the signature check on replayed `thinking` blocks in models such as Claude Opus 5.5. With N at 0, no block was there to check, so neither `MATCH` nor `MISMATCH` proves anything about preserved thinking. Expect 0 often on the first pair of a conversation and from harnesses that strip thinking.